A museum's audio guide team keeps exhibit facts on an MCP server, a remote service that offers tools at a URL. Their Go developer listed that server in a Claude API request, considered the job done, and left the `Tools` slice empty.

That request is only half of what the MCP connector (beta) requires. In the Go SDK, a call to `client.Beta.Messages.New` needs two parts: the server definition in `MCPServers`, and a `BetaMCPToolsetParam` in `Tools` that names the same server.

```go
Betas: []anthropic.AnthropicBeta{anthropic.AnthropicBetaMCPClient2025_11_20},
MCPServers: []anthropic.BetaRequestMCPServerURLDefinitionParam{
    {URL: "https://mcp.example.com/mcp", Name: "my-server"},
},
Tools: []anthropic.BetaToolUnionParam{
    {OfMCPToolset: &anthropic.BetaMCPToolsetParam{MCPServerName: "my-server"}},
},
```

The first half says where the server is and what it is called. The second half refers to it through `MCPServerName`. Both fields belong to `anthropic.BetaMessageNewParams`, and neither one replaces the other.